**Q: I assumed the C# MCP weather sample just passes the raw National Weather Service JSON through when there are alerts. Is that right?**

No, the `GetAlerts` tool in the C# Model Context Protocol (MCP) tutorial weather server builds readable text. For each alert it opens the `properties` object and writes five labeled lines: Event from `event`, Area from `areaDesc`, Severity from `severity`, Description from `description`, and Instruction from `instruction`. All alerts are then joined into a single string with `"\n--\n"` (two dashes on their own line) between them. Here `alerts` is the enumerated `features` array of the response:

```csharp
return string.Join("\n--\n", alerts.Select(alert =>
{
    JsonElement properties = alert.GetProperty("properties");
    return $"""
            Event: {properties.GetProperty("event").GetString()}
            Area: {properties.GetProperty("areaDesc").GetString()}
            Severity: {properties.GetProperty("severity").GetString()}
            Description: {properties.GetProperty("description").GetString()}
            Instruction: {properties.GetProperty("instruction").GetString()}
            """;
}));
```